**`fallbacks` entry shape, reused by the SDK middleware**

A `fallbacks` entry is one item of the Claude API's `fallbacks` request parameter. The client-side refusal fallback middleware (beta, Claude SDKs), which retries refused requests, borrows that shape for the items in its own fallback list. The shared shape doesn't mean that the two can be combined. A request that the middleware handles must leave `fallbacks` unset; when the parameter is present, the SDK raises an error and the request never goes out.